# Following one web-search case into the Claude eval viewer

Consider a research assistant built on Claude, evaluated with the `/claude-api build-eval` layout. For one case it thinks, calls a search tool and then answers.

**In the trace.** The call and its output become two distinct turns. The arguments are pretty-printed into `content`, and the thinking that led to the call is attached to the `tool_call` turn. Thinking that came before an answer would go in the `assistant` turn's `thinking` field instead.

```json
[
  {"role": "user", "content": "When does the city library open?"},
  {"role": "tool_call", "name": "search",
   "content": "{\n  \"query\": \"city library hours\"\n}",
   "thinking": "I should look up the hours."},
  {"role": "tool_result", "content": "Opens at 9am."},
  {"role": "assistant", "content": "The library opens at 9am."}
]
```

**In the perf columns.** The full viewer finds its default columns by exact key name on the `results.jsonl` row: `latency_s`, `tool_calls`, `web_searches`, and `usage` containing `input_tokens`, `output_tokens`, `cache_read_input_tokens` and `cache_creation_input_tokens`. A runner that never tracked `web_searches` would see zeros there. The remedy, also used when a flow has different per-case fields worth showing, is a `perf_fields` list in `.claude/hillclimb/<flow>/_state.json` naming what was measured.

**In the cost.** The runner records `model` and `usage` and does no pricing. When the full viewer is on disk it derives `cost_usd`; without it, the figure is calculated at reporting time from current model prices. Cache writes are charged at 1.25× the input price, and cache-read pricing varies by model. Should the assistant run on a model that the viewer's built-in price table lacks, `_state.json` needs a `prices: {model_id: {in, out}}` map for it.